Players of a pub-quiz app complain that the "this season in sport" round never covers matches from spring 2026. The questions come from Claude Fable 5, which was released on June 9, 2026, so the developer expected it to know those results.

The release date is the wrong guide. Claude Fable 5 (`claude-fable-5`) has a training data cutoff of January 2026 and a reliable knowledge cutoff of January 2026. The reliable knowledge cutoff is the date through which a model's knowledge is most extensive and reliable, and spring 2026 falls after it. The developer can paste recent match reports into the request, using the model's 1M-token context window, or pick a model with a later reliable knowledge cutoff: June 2026 for Claude Fable 5.2, or October 2026 for Claude Opus 5.6 and Claude Sonnet 5.6.